# The failure path of an agent in a Claude Managed Agents workflow run

A workflow run is one execution of a workflow, the program that a Claude Managed Agents agent writes to run many other agents. The feature, dynamic workflows, is in beta (header `managed-agents-2026-04-01`). When one agent inside a run fails, events pass through up to three stages, each with a different actor.

**Stage one belongs to the server.** In the usual case, the server gives the failed agent one more attempt. The second attempt takes place on a new thread, and the run's remaining agents go on working in the meantime. This retry is the common behavior, not a guarantee.

**Stage two belongs to the workflow program.** If the agent fails again, the program has two options. It can handle the failure, or it can allow the failure to end the run. The first option has a consequence for anyone reading the outcome: a run whose program handled a failure can still finish as `completed`. That status therefore doesn't prove that every agent succeeded.

**Stage three belongs to the session's agent.** Once the run has ended, the agent that the session runs normally gets a turn to read what happened. It can answer you at that point, or it can begin another run. Some cases postpone this turn, and in some it never comes.

Your influence enters through what you tell the session's agent. Ask it to report what failed, so that handled failures reach you. You can also give it guidance on what a run should do when an agent fails and on how a run should divide its work. For example: "If a document can't be processed, continue with the others, and list every failure in your answer."